Which of the Claude API's two web tools charges per use? Only web search does, at $10 USD per 1,000 searches plus tokens. Retrieving a page or document carries no per-request charge at all, so its cost depends entirely on how many tokens of that content join the conversation context, priced at the model's standard rates. The tool billed in this token-only way is the web fetch tool.